Colm, a finance analyst, plans to charge departments according to the Claude Code usage listed under each claude.ai Project, and he assumes the labels are verified. They aren't. Usage by Project, available to Enterprise organizations that are eligible for Project tags, is self-reported: developers can choose the Project, and Anthropic doesn't check that their work belongs to it. His figures show what was declared.

He also spots some usage with no Project, even though the company set a default for everyone. One possible cause is access. If Claude Code sends a Project that the person can't open in claude.ai, their usage might be reported with no Project.

Developers can check this at launch. When the startup line of an interactive session shows a UUID, they compare it with the address of a Project they are able to open, such as `https://claude.ai/project/<uuid>`.